**Q: Sales wants to promise Enterprise Frontier Safeguards to every company that signs up through our product, which runs on Claude Platform. Safe to put that in the deck?**

Leave it out. A platform that serves Claude to its own end customers can't give Enterprise Frontier Safeguards (EFS) to all of them, because not every customer can get EFS through you. When you onboard a customer, the EFS customer eligibility rules decide two things: how you establish whether that customer is eligible, and how you serve them if they end up without EFS. Plan onboarding with both outcomes in mind, so that a customer who doesn't get EFS still has a defined route for their requests.